An agent loop built on the Claude API has to recognize when a response is a midpoint and not a final answer. If Claude wants a tool run, the application executes it and carries on; the response marks this case with `stop_reason: "tool_use"`. If the model has only paused and is able to resume, as in agentic flows, the marker is `stop_reason: "pause_turn"`.